An application that lets users step backward through a list of agent sessions cannot rely on the Claude client SDKs' auto-paginating iterators, which only go forward. The code has to take the backward cursor from a response and supply it as the `page` parameter of its next request. That cursor is the `prev_page` field, which is `null` on the first page and is returned by `GET /v1/sessions` (Sessions API, beta) and by no other Claude API endpoint.